**My work is mostly about individual companies, things like their financials, news, dividends and splits. What are the relevant tools called in the Twelve Data connector for Claude?**

Ten of the 24 tools in the Twelve Data connector for Claude relate to companies and corporate events. For company information there are `get_company_info`, `get_company_news`, `get_financials`, `get_statistics`, `get_analyst_data` and `get_regulatory_data`. For corporate events there are `get_earnings`, `get_dividends`, `get_splits` and `get_ipo_calendar`. The four topics you mention each have a tool named after them: `get_financials`, `get_company_news`, `get_dividends` and `get_splits`. The connector's Claude marketplace listing gives these tools by name only, without parameter details.